A developer deciding which parts of `@anthropic-ai/sdk` count as its public API should leave out one directory in particular. The package is the Anthropic SDK for TypeScript, which gives server-side TypeScript and JavaScript applications access to the Claude API. Its repository, anthropics/anthropic-sdk-typescript on GitHub, marks a set of modules as excluded from the public API and states that they will change from one release to another. Those modules live in `src/internal`.